On the morning a newer model is announced, an engineering manager must decide whether switching will help her product or quietly break part of it. Kepler, the startup behind Kepler Finance, has a fast routine for that moment. According to Anthropic's April 30, 2026 article, when Anthropic ships a new model version, Kepler benchmarks it within hours. The team then knows exactly which stages of its pipeline improve, which regress and which need prompt adjustments. Behind this are automated evaluation pipelines that compare Claude's output with known-correct answers at every stage, and a rule that every model upgrade is tested against thousands of cases before going to production.